`components` and `content_scan` are two fields in a sample response from Get Plugin (`GET /v1/organizations/plugins/{plugin_id}`), the Claude API's Plugins API endpoint for Claude Enterprise organizations. `components` is an array, and its entry has `name`, `description` and `type`. `content_scan` is an object with `status`, `assessment` and `reason`. The values in this excerpt are examples:

```json
{
  "components": [
    {
      "description": "description",
      "name": "review-pr",
      "type": "skill"
    }
  ],
  "content_scan": {
    "assessment": "warn",
    "reason": "credential_exposure",
    "status": "completed"
  }
}
```